**A new version of your Claude model is out: test, then switch**

Most upgrades lowered the cost of a solved task in Anthropic's coding tests, but "most" leaves room for exceptions, and a newer model may raise what each task costs you. Try the new version on tasks from your own workload first. When comparing it with your current model, set the per-token price aside and judge by cost per completed task.